Running a single Claude Managed Agents session (beta) without the agent's MCP servers can take two overrides in one create request. Any `mcp_toolset` entry pointing at one of those servers has to be removed, which is done by overriding `tools`. If such an entry remains in the tools the session would use, the API answers with status 400. Once the entries are gone, setting `mcp_servers` to `null` or an empty array in `agent_with_overrides` clears the servers.